Priya owns her company's Claude organization. A backend engineer holds the token for an internal service that Claude Code sessions need to call, and Priya has considered making him an owner for an afternoon so he can enter it himself.

An agent proxy credential provisioning link removes the need for that promotion. It is a one-time link that an organization owner generates so that a teammate can submit a credential into a target agent proxy profile without holding the owner role.

Anthropic's Compliance API logs the moment the link is created as `ccr_agent_proxy_provisioning_link_generated`. The activity holds `link_id`, which identifies the link, and `profile_id`, the profile in which the submitted credential will be created, for example `"capp_01HX..."`. Priya can list these events later:

```
GET /v1/compliance/activities?activity_types[]=ccr_agent_proxy_provisioning_link_generated
```